**Q: I've been asked to staff our first AI pilot and have never done this before. Who needs to be on the team?**

A: Anthropic's Enterprise AI Transformation Guide names four roles. A pilot lead owns the outcomes and coordinates across functions. Technical resources handle implementation and troubleshooting. Business users provide domain expertise and test real-world scenarios. Executive sponsors remove organizational barriers and maintain stakeholder alignment. The guide also advises that the team have dedicated time commitments, rather than taking on the pilot as an additional responsibility when people are already stretched.